`egressProxyPacUrl`, named Proxy auto-config (PAC) URL in the app, is a string key available in Claude Desktop on 3P since version 1.44121.1. Its value is the URL of a PAC file, which decides the proxy for each request. When `egressProxyUrl`, the key for a single fixed HTTP proxy, is also set, `egressProxyPacUrl` wins. If the app cannot fetch the PAC file, it connects directly.